**Watching a repository or channel nobody has time for**

Teams often have a repository or a channel that goes unchecked because everyone is busy. You can name the specific changes that matter there and have Claude look out for them. Once one turns up, Claude sends an alert or summary to the channel where the task was set up. Claude Tag calls recurring tasks routines, and this particular type is continuous monitoring.